**I'm going through the history of our dependencies, and a colleague says Claude Opus 4.1 got flagged as deprecated in the AWS TypeScript package at some point. Do you know which release did that?**

Your colleague is right. Version 0.4.0 of the AWS SDK package in Anthropic's TypeScript SDK repository (`packages/aws-sdk` in `anthropic-sdk-typescript`) marked Claude Opus 4.1 as deprecated. That release was dated 2026-06-05, and the change was listed among its API features. It came after 0.3.0 (2026-05-11), the version that added the AWS client for Claude Platform on AWS, so 0.4.0 is where the deprecation marking for Claude Opus 4.1 first appeared in this package.